**`tools.agent_toolset_20260401.configs`**

`configs` is the read-only list of per-tool configurations inside `tools.agent_toolset_20260401`. It is part of the `anthropic_beta_bedrock_agent` data source, which the Anthropic Terraform provider uses to read a Managed Agents agent on Amazon Bedrock. The nested schema of the list covers eight agent tools, each as its own attribute:

```
bash
edit
glob
grep
read
web_fetch
web_search
write
```

A given tool is addressed by its name under the list, as in `tools.agent_toolset_20260401.configs.grep`.